A customer-support bot for a bike shop drops its oldest messages when a chat grows long, and the developer wants to keep doing so. It runs on Claude Fable 5.1, whose preserved thinking applies a prefix check: returned thinking blocks must match the conversation that produced them. After a cut, a client-written summary, or a pause following threshold compaction, thinking in the kept turns fails.

The Claude API leaves him two choices. He can remove the `thinking` and `redacted_thinking` blocks from those turns while retaining their other blocks. Or he can ask the API to drop failing blocks, on every request that includes the turns, using the `thinking-binding-controls-2026-08-01` beta header and this Python setting:

```python
thinking={
    "type": "adaptive",
    "block_binding": {"prefix_mismatch_behavior": "drop_block"},
}
```

With either route, Claude Fable 5.1 sees those turns minus the reasoning, and output tokens can increase.